The resolution drafting notes of the corporate-legal `/written-consent` skill, in Anthropic's claude-for-legal repository, start with the rule "Be precise." The stated reason is that vague resolutions create problems in due diligence. The notes contrast two wordings for a board consent. "Approved the transaction" is described as not useful. "Approved the Asset Purchase Agreement dated [date] between [Buyer] and [Company], substantially in the form attached hereto as Exhibit A" is the useful version, and it identifies the agreement, its date, its parties and its exhibit.